Structured outputs are a capability of the Claude API that holds Claude's responses to a specific JSON schema. When a response finishes normally, it is valid against that schema and can be parsed. They are not a separate tool. Instead, they enhance the Messages API in one or both of two places: the format of the response, and the validation of tool parameters.